**Why does `baseline/` have fewer files than `v1/`?**

*Newcomer here. I compared the two folders from our Claude hill-climbing run and worried that the baseline failed to write something.*

Nothing is missing. In an eval hill-climbing loop, `baseline/` is the run taken before any edit, so it has no change to record. A round directory such as `v1/` has the same `results.jsonl`, `summary.json` and `traces/`, plus two files about that round's change:

- `change.md` comes from the analyzer, the step that reads train transcripts and proposes the change. It says what changed this round and why.
- `change.patch` is the actual diff applied to the codebase.

Open the first for the reasoning and the second for the exact lines edited.